**The resolved-address check in Anthropic Sandbox Runtime (srt)**

Anthropic Sandbox Runtime (`srt`) filters network traffic through a proxy whose allow and deny lists match by name. Whoever controls a permitted name's DNS controls where it points, so the proxy resolves an allowed hostname once, drops any address in a denied set, and dials a surviving address.

The fixed part of the denied set contains:

- loopback: `127.0.0.0/8`, `::1`
- unspecified: `0.0.0.0/8`, `::`
- link-local: `169.254.0.0/16`, `fe80::/10`
- multicast: `224.0.0.0/4`, `ff00::/8`
- broadcast
- cloud instance-metadata and platform endpoints outside link-local: `100.100.100.200`, `168.63.129.16`, `192.0.0.192`, `fd00:ec2::/32`, `fd20:ce::254`, `fd00:c1::a9fe:a9fe`, `fd00:42::42`

Three further groups depend on the machine and the configuration. Every address currently assigned to one of the host's own network interfaces is denied, because a service bound to `0.0.0.0` answers on the LAN or global address exactly as on loopback. Every IP literal in `deniedDomains` is denied, honouring its `:port` if it has one. So is anything in `deniedResolvedAddresses`.

IPv4 entries also match IPv6 forms that carry an IPv4 address. IPv4-mapped, IPv4-compatible and IPv4-translated addresses, the NAT64 well-known prefix (`64:ff9b::/96`) and 6to4 (`2002::/16`) are judged by the embedded IPv4 address. The local-use NAT64 prefix `64:ff9b:1::/48` and network-specific prefixes are not decoded, since RFC 6052 allows the IPv4 in several positions. On such a network the user lists the prefix's translations of denied ranges, such as `<prefix>::a00:0/104` for `10.0.0.0/8`.

The check governs only what the proxy dials. It is not evaluated for connections routed through `parentProxy` (including one picked up from `HTTP_PROXY` / `HTTPS_PROXY` in srt's own environment) or `mitmProxy`, because that hop resolves the name and owns its address policy. On macOS, `allowLocalBinding` separately lets the sandboxed process connect to loopback ports without the proxy.